Which event category fits "a person stated that a security control is in place"? A developer at a regional newspaper group has been filing such Anthropic records under a catch-all bucket named `misc`.

The record is an `org_security_control_attestation_updated` activity, one of the Security posture activities in the Compliance API. An attestation is a person's statement about a control. Anthropic maps the activity to the Entity Management class of the Open Cybersecurity Schema Framework (OCSF 1.6.0, an open schema for security events). That class reports an operation on a managed entity, and here the entity is the organization's attestation for a security control. Four values are constant:

```json
{
  "class_uid": 3004,
  "category_uid": 3,
  "entity": {
    "type_id": 99,
    "type": "Security control attestation"
  }
}
```

Category `3` is Identity & Access Management. Entity type `99` means Other, and `entity.type` supplies the descriptive label.